Requests from a C# service do not switch to the newest Claude API version just because one has come out. They keep using the API version that was current at the time the client library's major version was released. All Claude API requests run under some API version, and in the Anthropic C# SDK (the `Anthropic` package on NuGet) the choice follows from the major version that the project has installed. As an example of the pairing, SDK version 13.0.0 is the first to use `2026-10-21`.